**`ANTHROPIC_API_KEY`, `ANTHROPIC_AUTH_TOKEN` and `apiKeyHelper` override a claude.ai login**

`ANTHROPIC_API_KEY` and `ANTHROPIC_AUTH_TOKEN` in your shell, and `apiKeyHelper` in `settings.json`, each take precedence over a claude.ai login in Claude Code. That matters for `/schedule`, the command for cloud scheduled tasks (research preview), because it requires a claude.ai subscription login. If any of the three is set, remove it so that the claude.ai login applies. Anyone using an Anthropic profile or a federation credential needs to switch that off as well.